An engineer who runs a Model Context Protocol (MCP) server wants to try her code against the upcoming specification before it is final. Her fallback idea is to hand-patch her SDK dependency from draft specification text, which she would prefer to avoid.

The MCP release cycle has a milestone for this, called SDK beta. It falls 1.5 months before release, and at that point Tier 1 SDKs publish betas that support the frozen specification. "Frozen" refers to the soft freeze at 2.5 months before release, when the release scope is fixed.

If her server uses a Tier 1 SDK, she can plan to test with its beta from that milestone onward. The milestone is stated for Tier 1 SDKs only. Its exact date for each release appears at https://voting.modelcontextprotocol.io/p/releases.